Lukas builds internal tools for a museum and is tired of pasting the same permission check into every route of his Node server that talks to Zoom.

The Authorization Patterns reference in the Zoom plugin for Claude shows an example Express.js middleware factory, `requireScopes(requiredScopes)`. It takes a list of scopes (named permissions on an OAuth token) and returns a middleware function for a route. These are its key lines, where `getTokenInfo` is the reference's example helper that returns token information including scopes:

```javascript
const token = req.headers.authorization?.replace('Bearer ', '');
const tokenInfo = await getTokenInfo(token);
const tokenScopes = tokenInfo.scope.split(' ');
const missingScopes = requiredScopes.filter(
  scope => !tokenScopes.includes(scope)
);
```

The first line strips the `Bearer ` prefix from the header. The token's `scope` value is a space-separated string, so it is split on spaces. The filter keeps any required scope the token lacks. Lukas writes it once in his backend and reuses it.